An IT support specialist, Fatima, has a ticket from a developer whose Claude Code session won't link up with Google Chrome. The developer already chose "Reconnect extension" in `/chrome` and restarted both programs.

Her next check is the native messaging host configuration, which Claude Code installs when Chrome integration is first enabled and which Chrome reads on startup. If the Claude in Chrome extension still won't connect, she verifies that it exists. For Google Chrome the location depends on the operating system:

* **macOS**: `~/Library/Application Support/Google/Chrome/NativeMessagingHosts/com.anthropic.claude_code_browser_extension.json`
* **Linux**: `~/.config/google-chrome/NativeMessagingHosts/com.anthropic.claude_code_browser_extension.json`
* **Windows**: the key `HKCU\Software\Google\Chrome\NativeMessagingHosts\` in the Windows Registry

On Windows she looks in the registry instead of a folder. These paths apply to Google Chrome only, since Edge and other Chromium-based browsers have their own locations.